**Which Evidence Answers Which Question in an `anthropic` Python SDK Upgrade**

An upgrade of the `anthropic` Python SDK from 0.x to 1.x raises four questions, and each has its own source of evidence.

*What version is the project on now?* Two readings are needed. One is the `anthropic` requirement written in the project's manifests, the files that declare its dependencies. The other is the version actually installed, which can be read whenever a project environment is available:

```bash
python -c "import anthropic; print(anthropic.__version__)"
```

*What has been released?* PyPI answers this, through either of two commands:

```bash
pip index versions anthropic
curl -s https://pypi.org/pypi/anthropic/json
```

The second command returns JSON, and the published versions are the keys under `releases`.

*What changed between 0.x and 1.x?* The authoritative list is `MIGRATION.md` in the SDK's repository. An upgrade guide is useful for planning the work, but where a guide and `MIGRATION.md` describe a change differently, the repository file is the one to follow, and the disagreement should be noted in the upgrade report.

*Were any call sites missed?* A call site is a place in the project's code that uses the SDK. Almost every edit that 1.x requires is mechanical, and `pyright` or `mypy` reports nearly all of them. Two limits apply. The type checker only flags these edits once 1.x is installed, and "nearly all" leaves a remainder. Its output therefore works as a second opinion on an inventory of call sites built by searching the code, and it does not replace that inventory.